**Comparing two designs on paper: an invoice-sorting agent on the Claude API**

Two designs are on the table for an agent that sorts invoices. The fair basis for comparison is the whole task, meaning all the model calls in the loop plus the time between them, and not the speed of one reply. The estimate uses the approximation:

> task time = calls × time to first token + output tokens ÷ output speed + everything else

Every number in the table is an assumption made for the exercise.

| Input | Design A | Design B (smaller model) |
|---|---|---|
| Calls | 4 | 7 |
| Time to first token | 1.5 s | 1.0 s |
| Output tokens, thinking included | 1,200 | 1,800 |
| Output speed | 60 tokens/s | 90 tokens/s |
| Everything else | 5 s | 8 s |
| **Estimate** | **31 s** | **35 s** |

Design B starts each response sooner, but that delay is paid once per call: 7 × 1.0 s exceeds 4 × 1.5 s. Call count and time to first token are separate ways to shorten a task, and a gain in one can be lost in the other.

The generation term ties at 20 s. It falls when a design emits fewer tokens or emits them faster, and B's extra speed is cancelled by its extra volume. The token row includes thinking even though this agent never displays it.

The table has a limit. Nobody knows B's real call and token counts until it runs. A smaller Claude model can finish later than a larger one, and a prefetch added to either design can delay the first token. The first-order equation does not predict such effects, so both designs need to be timed before one is chosen.